A freelance illustrator sends proofs to clients as PDFs. She would like each early proof to carry a mark across it, wants a password on her price sheet, needs to take the password off an old portfolio file of her own, and has an agreement waiting for her signature.

Four tools in the Avanquest PDF API Extension line up with those tasks. The extension is an MCP server, listed in the Claude marketplace, through which Claude Desktop accesses PDF tools from the Avanquest PDF API. Watermarking is done with `pdf_add_watermark`, and password protection with `pdf_password_protect`. Unlocking has its own tool, `pdf_unlock`. Signing uses `sign_pdf`, whose name puts the verb first instead of starting with the `pdf_` prefix that the other three share.